**Worked example: two Web failures in a Zoom Meeting SDK app**

Consider a developer whose web app lets hosts start Zoom meetings and lets attendees join them. Both paths are failing. The steps below apply the Meeting SDK Signature Playbook from the partner-built Zoom plugin for Claude.

**The host cannot start the meeting.** The error is 4003 Invalid Parameter, which the playbook describes as common on Web "start" flows. The developer looks first at `role`, which has to match the action: starting as host calls for `1`, while `0` is for joining as an attendee. Suppose the host's signature was built with `0`. That is a role mismatch, one of the two causes the playbook gives for 4003. The other is missing host requirements, so the developer also checks whether a ZAK is being supplied, since the playbook says host start flows often need one.

**An attendee cannot join.** This failure looks like authentication trouble. The developer confirms that `role` is `0` and that `meetingNumber` contains digits only, as the playbook requires. The meeting has a passcode, and the app uses the Web Client View, whose join call is `ZoomMtg.join`. In that call the passcode key is spelled this way:

```
passWord
```

The W is a capital letter. Per the playbook, when a meeting has a passcode and this key is missing or misnamed, the join fails in a manner that resembles an auth problem. In this example the key had been misnamed, and the developer corrects it to `passWord`.